**Token and audience validation on MCP servers**

Token validation is the first duty of a Model Context Protocol (MCP) server that accepts tokens from the OAuth Client Credentials extension, `io.modelcontextprotocol/oauth-client-credentials`. The extension lets automated clients obtain an access token from an authorization server with no user present, then send it as `Authorization: Bearer <access_token>`. The server must validate that access token and also its audience. This check applies to each request, so an earlier request that passed validation does not exempt a later one.